**Where Claude is guided to stop and confirm**

Solving a captcha, making a purchase or engaging in a financial transaction, handling sensitive data, deleting a file, and modifying system files are the cases where Claude has "strong guidance" to require explicit confirmation. File deletion is covered twice, since it separately requires the user's permission. Anthropic's product guide describes these as the two safeguards worth knowing about in Claude Cowork.